Click-to-Call from Lead Table is a Zoom Phone scenario in the partner-built Zoom plugin for Claude, which lives in Anthropic's `knowledge-work-plugins` repository. It starts calls from contact rows in one of two ways: with `zp-make-call`, or with a URI scheme launch, meaning a link that opens an application through its own scheme. The scenario also subscribes to call status events and uses them to update the user interface.